The xlsx skill in Anthropic's anthropics/skills repository sets rules on appearance and on fidelity to the request. Claude is to use a professional font, with Arial and Times New Roman given as examples, throughout the workbook unless the user says otherwise. It is also to follow the user's spec literally: exact tab names, exact column headers and the formula the user spelled out. In the skill's words, "A redesign that computes something else fails, however elegant."